**What a listing proves about its remote URL**

Seeing a URL in a remote Model Context Protocol (MCP) server listing says nothing verified about who controls that URL, under any authentication method. What the publisher has proven, by authenticating, is control of the namespace at the front of the server's `name`. This namespace-only check is the MCP Registry's ownership verification, which runs at publish time in the Registry's preview.